**Why one Claude Agent SDK call reports usage several times**

Calling `query()` once does not always mean one exchange with the model. Claude may answer, run tools, receive their output, and then answer again, all inside the same invocation of the Claude Agent SDK function, in TypeScript or Python. Each request/response round sends at least one assistant message with token counts attached, which is why usage shows up repeatedly in the message stream. The SDK's name for one such round is a step.